**Turning off tracing from the Anthropic Go SDK**

An app that registers a global OpenTelemetry tracer provider, but does not want spans or trace context headers from anthropic-sdk-go, has two ways to opt out of the tracing introduced in release 1.81.0 (2026-10-14). One is a setting:

```
ANTHROPIC_OPEN_TELEMETRY=false
```

The other is made in Go code, by handing the client an option:

```go
option.WithoutOpenTelemetry()
```

Either one is enough to switch the SDK's OpenTelemetry tracing off.